A catering company's 3 a.m. agent prepares supplier orders, but some mornings the chef finds it stalled partway, having asked for permission to use a tool or posed a question that nobody was awake to answer. The agent runs on the company's self-hosted Claude Managed Agents server.

The job is a scheduled deployment, which starts an agent at set times with no one present. A scheduled run can still stop to wait for a person, and a wait for approval can hold a worker for an hour.

Two changes address the stalls. The developer gives the agent tools that need no approval. She also says in the run's first message that nobody is there to answer questions, for example:

```
Prepare today's supplier orders. Nobody is here to answer questions during this run.
```